# How to try `/ip-legal:infringement-triage` before configuring a profile

These steps cover a first run of the infringement triage skill in the ip-legal plugin of Anthropic's claude-for-legal repository, for a user whose practice profile has not been filled in.

**1. Start the skill.** It can be invoked with no arguments, in which case it asks which right is at issue and for the facts.

```
/ip-legal:infringement-triage
```

**2. Respond to the configuration prompt.** When the profile contains `[PLACEHOLDER]`, the skill directs Claude to offer either `/ip-legal:cold-start-interview` (billed as 2 minutes) or a run on generic defaults. Say "provisional" to take the second option.

**3. Know what provisional mode assumes.** The defaults are a middle risk appetite, the lawyer role, US jurisdiction and no playbook. Having no playbook means Claude does the full analysis instead of matching against a list of positions.

**4. Choose the right to triage.** The menu has five entries:

1. Trademark: confusion, dilution or false advertising
2. Copyright: substantial similarity, fair use, DMCA safe harbor
3. Patent: claim-chart first pass, literal read plus doctrine of equivalents
4. Trade secret: secrecy, reasonable measures, misappropriation
5. Mixed / not sure

**5. Answer the intake.** Claude asks whether you are the potentially senior party or the potentially accused one, which country, circuit or court governs (US federal if unspecified, with a flag if foreign law may apply), whether a statute of limitations or laches clock is running, and what exhibits you hold. It is instructed to wait for your answer before walking any factors.

**6. Read the labels.** The reviewer note and every finding block carry the tag `[PROVISIONAL]`, and the output ends by recommending `/ip-legal:cold-start-interview` for results calibrated to your playbook, jurisdiction and risk appetite. The result is a triage for attorney review and is not a finding of infringement.